The owner of a job shop hesitates before typing in his burden rate. He wants to know where the number will end up, and whether it could show on a quote sent to a buyer.

In the Claude for Manufacturing plugin he should hear the answer before the question is put. Step 10 of the `onboarding` skill, which captures commercial rates such as labor rate, burden rate and margin rules, tells Claude to say first where the numbers go: onto the plant's private rates page in their Claude account, never the setup page and never a customer quote. If the owner prefers a stricter route, the plant can set the `MFG_*` environment variables instead. A rate set in the environment wins over the rates file, and Claude is told not to ask for it.